**Q: My understanding is that the TRES onboarding ends by exporting unknown counterparty addresses, importing them back once they're labeled, and then setting up rollups. Have I got that straight?**

You have. The last three steps in the roadmap of the tres-onboarding skill, part of the TRES Finance plugin for Claude Code, are:

6. **Export Unidentified Addresses**, which extracts 3rd-party addresses from transactions
7. **Import Contacts**, which labels the identified addresses and imports them back into TRES
8. **Rollup Rules**, which sets up transaction aggregation for high-volume wallets

Steps 6 and 7 work as a pair, since the addresses pulled out in one are the ones brought back as contacts in the other.